**Deleting the chat table too soon**

A tabletop-campaign planner stores conversations on Claude API message threads, and its developer proposes dropping the app's own history table and saving only the code needed to continue a paused turn.

That plan breaks with Resumable Messages (beta, header `resumption-2026-10-08`). The thread stores the complete blocks and the app keeps the resumption token, but the thread's server storage expires long before the token does. A game master returning later could hold a valid token for a thread whose storage is gone. The app should therefore keep the conversation and the complete blocks as well as the token.

One case is easy to drop by accident. If a turn ends with no complete block and the app doesn't resume it, its `assistant` message stays in the app's copy with empty `content`.